**Resumable Messages and `pause_turn`**

Resumable Messages is a beta feature of the Claude Messages API under which one turn can span several requests. It changes how an application continues after `pause_turn`, the stop reason for a server-tool loop that reached its iteration limit. If the request enables Resumable Messages, continue the paused response with its resumption token. A continuation request that enables the feature but carries no token can return a 400 error.